# Design note: choosing keys for a Claude Enterprise plugin inventory

**Context.** We are storing the results of the Plugins API (Claude Enterprise organizations only, called with an Enterprise Admin API key) in an internal database and need keys for plugins and versions.

**Plugin key: `id`, not `name`.** A plugin's `name` is unique inside its marketplace but not across the organization, so two marketplaces can each hold a plugin with the same name. It is also unstable for some rows. An organization-owned plugin keeps its name, but a member who renames their own plugin in claude.ai changes it. We key on `id`, which has the `plugin_` prefix, and store `marketplace_id` (prefix `marketplace_`) beside it.

**Version key: the `pluginver_` ID, not `manifest_version`.** `manifest_version` is the declared `version` minus one leading `v` or `V`, so `"v1.4.0"` becomes `"1.4.0"`. It is not unique, and no upload is refused because of its `version`. It is `null` when the remainder does not begin with a digit (`"latest"`), for more than 64 characters, for characters outside ASCII letters, digits, `.`, `+`, and `-`, or when the version was not recorded. We store `served_version_id` (what members are served) and `latest_version_id` (the newest version). We also store `served_version_pinned`, which turns from `false` to `true` once the plugin is pinned and stays there.

**Lookup errors.** `GET /v1/organizations/plugins/{plugin_id}` fails in two distinct ways. A value without the `plugin_` prefix, such as a name or a version ID passed by mistake, returns `400`, which we treat as a bug in our code. A correctly prefixed ID that is absent from the organization's inventory returns `404`, which we log as not in inventory.